**I run sales for a tiny team and I'm not technical at all. If I hook Bigin up to Claude, do I have to learn some query language, or can I just ask for things the way I'd ask a colleague?**

You can ask in ordinary words. According to its Claude marketplace listing, the Zoho Bigin connector supports "day-to-day sales and CRM workflows through natural language". The listing says that the connector lets users handle their sales pipeline and their customer relationships directly through AI. A pipeline here is the series of stages a deal passes through, and CRM is short for customer relationship management. Routine sales work in Bigin by Zoho CRM is what the listing presents the connector as being for.